The review-contract skill, found in the Legal Productivity Plugin of Anthropic's anthropics/knowledge-work-plugins repository, gives key review points for insurance, force majeure and payment clauses. Insurance is reviewed for coverage requirements, minimums and evidence of coverage. Force majeure is reviewed for scope, notification and termination rights. Payment terms are reviewed for net terms, late fees, taxes and price escalation.